**True or false: a self-test on Claude Sonnet 5.6**

Judge each statement about Claude Sonnet 5.6 (`claude-sonnet-5-6`) before reading the answer below it.

**1. Starting the assistant's reply for it is always a safe request setting.**
False. That technique is called prefill, and it is among the settings that can return a 400 error on Claude Sonnet 5.6.

**2. Sampling parameters copied from an older integration deserve a check.**
True. Sampling parameters, which influence how output tokens are selected, can also trigger a 400 on this model. The "Request requirements" section of the Claude Sonnet 5.6 migration guide covers such settings: https://platform.claude.com/docs/en/models/sonnet-5-6/migration-guide#request-requirements.

**3. Once the settings are clean, the known causes of a 400 are exhausted.**
False. Request settings (forced tool use, prefill and sampling parameters are the named examples) form one kind of cause. The other kind is editing earlier turns while sending thinking blocks, the model's returned reasoning, back to Claude Sonnet 5.6.

**4. The system prompt behind Claude Sonnet 5.6 on claude.ai is unpublished.**
False. Anthropic's system prompts release notes include the prompt that the model uses on claude.ai and the Claude apps.

**5. Aliases and pinned snapshots are explained together with model IDs.**
True. The "Model IDs and versioning" page describes how all three work, at https://platform.claude.com/docs/en/about-claude/models/model-ids-and-versions.

**6. One ID string works on every platform.**
False. Amazon Bedrock (bedrock-runtime) expects `global.anthropic.claude-sonnet-5-6`, while the Claude API uses `claude-sonnet-5-6`.